For $0.59 USD per run on average, Claude Sonnet 5 triaged 20 issues with the 5-minute prompt cache while also receiving 25 tokens of status text. Anthropic recorded that figure on August 18, 2026, and repeating the configuration later gave $0.61 USD. The savings from caching survived because of where the text sat: beyond the final cache breakpoint, which closes the cached part of the prompt, at the end of the newest user turn. That position is the cache-preserving place for a status line.